"Confirm Lifecycle Order", the third step of the Zoom plugin's Contact Center Android runbook, lays out four stages for a Zoom Contact Center integration on Android:

1. Initialize the SDK context early.
2. Get the channel service and register listeners/delegates before taking actions.
3. Authenticate or log in where required.
4. Start or fetch the channel UI and handle engagement status transitions.

The runbook belongs to the Zoom plugin for Claude in Anthropic's knowledge-work-plugins repository.